# Questions and Answers: New Resources in the Linear Managed Agents Quickstart

These answers concern the Linear × Claude Managed Agents bridge in `managed-agents/linear` of the anthropics/claude-quickstarts repository, where the `ant` CLI's `ant apply` command creates resources from files.

**How is a new resource added?**
You write one more file: another `agents/<name>.md`, a `vaults/<name>.yaml`, or a `memory_stores/<name>.yaml`. Then you apply, naming only the directories that exist:

```bash
ant apply --yes agents environments memory_stores vaults
```

**Where does the new resource's ID end up?**
It is recorded in `claude-lock.json`. Code in `src/resources.ts` should read it in the manner already used for the agent's ID.

**When is a vault file needed?**
The MCP tools extension uses one. Connecting something like GitHub or Linear MCP lets the agent act and not only reply. The credential goes in `vaults/<name>.yaml`, which `ant apply` manages from ant 1.34. The file `agents/linear-assistant.md` gains `mcp_servers` and `mcp_toolset`, and the session is given `vault_ids`.

**When is a second agent file needed?**
The Multiagent extension refers to one. It arranges a coordinator and a roster of subagents through this setting in `agents/linear-assistant.md`:

```
multiagent: {type: coordinator, agents: [./<other>.md]}
```

**How does the roster's file path become a usable reference?**
Running `ant apply` handles it, resolving the path and pinning the version.